Anthropic's clinical-note-extract skill, in the anthropics/healthcare GitHub repository, returns one structured record per clinical note and leaves two kinds of further work to others. It does not reason over the extracted values, so causality, temporality across notes and eligibility logic are a downstream skill's job. It also does not perform cross-note reconciliation: when two notes disagree about a value, the caller reconciles them.